**Get Google-Managed Data Controls**

"Get Google-Managed Data Controls" is a beta endpoint of the Claude API, called with the `GET` method:

```
GET /v1/user_profiles/{user_profile_id}/providers/google/data_controls
```

The path carries the ID of a user profile. The response gives that profile's encryption keys and storage buckets for Claude on Google Cloud's Agent Platform, and it includes each region's status.